**A customer wants a price that no prompt text contains**

Someone shopping for car insurance asks for a personalized quote, and the figure depends on the vehicle and the driver. A Claude support agent needs a way to obtain that information during the conversation, or to trigger an action in another system. The developer's first move is to enumerate every external tool or API the prompt should rely on; Anthropic's insurance walkthrough picks one, for calculating the quote. The Claude API feature that supplies these dynamic and agentic capabilities is client-side tool use, in which the application runs the tools that Claude requests.